**`SKILL.md` in Claude Code**

`SKILL.md` is the file every Claude Code skill needs. It has two parts: YAML frontmatter between `---` markers that tells Claude when to use the skill, and markdown content holding the instructions Claude follows when the skill runs. The directory name becomes the command you type, unless the frontmatter sets `name`, which is then used. The `description` helps Claude decide when to load the skill automatically.

```yaml
---
description: Summarizes uncommitted changes and flags anything risky. Use when the user asks what changed, wants a commit message, or asks to review their diff.
---

## Current changes

!`git diff HEAD`

## Instructions

Summarize the changes above in two or three bullet points, then list any risks you notice such as missing error handling, hardcoded values, or tests that need updating. If the diff is empty, say there are no uncommitted changes.
```